**Claude Cookbook Programmatic Tool Calling guide: what did the non-PTC run actually conclude?**

Three of eight engineers were over budget. The guide (November 24, 2025) first ran a baseline with regular tool calling, where each tool result goes back through the model, before trying Programmatic Tool Calling (PTC), where Claude's code calls the tools. In that baseline, `claude-sonnet-4-6` analyzed Q3 approved travel expenses for ENG001 to ENG008 from a mock team expense API. Measured against the standard $5,000 quarterly travel budget, it reported these as exceeding it:

- Alice Chen (ENG001): $6,753.62
- Carol White (ENG003): $6,483.49
- Grace Taylor (ENG007): $5,289.35

The other five came in under the limit, with Henry Park (ENG008) closest at $4,891.18.